**Controls that limit Claude Desktop to an organization**

Device management, network controls, and inference provider access policies are the three kinds of control that remain in force after a Claude Desktop user stops using the organization's Enterprise Admin Console settings:

- **Device management** means deploying the `forceLoginOrgUUID` key in a machine-level managed profile.
- **Network** controls are set at the organization's firewall or secure web gateway.
- **Inference provider** access policies decide who can send model requests to the provider.